**Questions and answers: from topic to video in the Zoom plugin's Next.js App Router example**

These answers describe the Zoom Video SDK code for the Next.js App Router in the Zoom plugin, a partner-built plugin for Claude.

*What does the browser send to obtain a signature?* It makes a POST request to `/api/signature` with the session topic and a role:

```tsx
const res = await fetch('/api/signature', {
  method: 'POST',
  headers: { 'Content-Type': 'application/json' },
  body: JSON.stringify({ topic, role: 1 }),
});
const { signature } = await res.json();
```

*Where do those two values end up?* The server places them in the payload of a JWT, the signed token that serves as the signature. The topic becomes `tpc`, and the role becomes `role_type`, written as `role || 1` so that a missing role defaults to 1. The remaining fields are `app_key`, taken from `ZOOM_SDK_KEY`, then `version: 1` and the timestamps `iat` and `exp`.

*Does the topic appear again?* Yes. It is the first argument of `await client.join(topic, signature, userName)`, followed by the returned signature and the user's name.

*When is the media stream obtained?* The example calls `client.getMediaStream()` after the join call has been awaited.

*Is `startVideo()` the last step in showing the local user's video?* No. After `await stream.startVideo()`, the code fetches the user through `client.getCurrentUserInfo()` and calls `stream.attachVideo(currentUser.userId, VideoQuality.Video_360P)`. That call yields an element, and `containerRef.current?.appendChild(element)` adds it to a container div on the page.